# How to create an MCP server and register a tool in TypeScript

These steps follow the weather server built with the TypeScript SDK for the Model Context Protocol (MCP), version 2.0.0 or higher, on Node.js 24 or higher.

1. **Create the instance.** Call `new McpServer()` with a name and a version. The weather server does this in `buildServer()`, the function that also registers its two tools, `get_alerts` and `get_forecast`.
2. **Prepare the annotations.** These are hints for the host, the application that connects to the server. Both weather tools only read from the National Weather Service API, so one object serves both. A host should depend on such hints only when it trusts the server.
3. **Constrain the input.** `inputSchema` is a zod object that limits and documents each argument. Here `state` must be exactly two characters.
4. **Register.** `server.registerTool()` takes the tool name, a config object and an async handler. That handler executes the tool's logic and receives the input arguments.

```typescript
import { McpServer } from "@modelcontextprotocol/server";
import * as z from "zod/v4";

const weatherToolAnnotations = {
  readOnlyHint: true,
  destructiveHint: false,
  idempotentHint: true,
  openWorldHint: true,
};

function buildServer(): McpServer {
  const server = new McpServer({
    name: "weather",
    version: "1.0.0",
  });

  server.registerTool(
    "get_alerts",
    {
      title: "Get Weather Alerts",
      annotations: weatherToolAnnotations,
      description: "Get weather alerts for a US state.",
      inputSchema: z.object({
        state: z
          .string()
          .length(2)
          .describe("Two-letter US state code (e.g. CA, NY)"),
      }),
      outputSchema: alertsOutputSchema, // zod object defined earlier in the file
    },
    async ({ state }) => {
      // fetch the alerts and return the result
    },
  );
  // ...
}
```

The config holds five fields: `title`, `annotations`, `description`, `inputSchema` and `outputSchema`.